Claude Enterprise supports Microsoft Purview sensitivity labels (MIP), according to an Anthropic announcement dated December 9, 2026. These labels are the classification that a company already uses for its files and email. With the support in place, a company can apply that same classification to how its employees use Claude.